**No Helm release exists in our cluster because we applied raw manifests for the Claude Enterprise MCP tunnel. How do I take that install out?**

For an install deployed with `kubectl apply`, Kustomize included, use the Helm removal instructions wherever your tool has none of its own. The stop step changes: leave out `helm uninstall` and the `&&` before it.

```bash
kubectl -n mcp-tunnel scale deployment/mcp-tunnel --replicas=0
kubectl -n mcp-tunnel wait --for=delete pod --timeout=330s \
  -l app.kubernetes.io/instance=mcp-tunnel,app.kubernetes.io/component=gateway
```

Once the pods are gone, finish by deleting the resources in this install's manifests from the cluster. A timed-out wait calls for `kubectl -n mcp-tunnel get pods` to spot a stuck pod before you retry. These steps retire one install among several; for the last install, remove the tunnel instead.